Two questions come up when reviewing a tool that Claude already uses from Slack through Claude Tag: in which places may Claude use it, and which credentials does Claude have for it? The first is answered by **Assign access**, and the second by the **Access from** table. Both are on the connector's own page, which is also where they are changed. An admin gets there by choosing the connector on the **Claude's connectors** tab, found under **Claude's access** in **Organization settings > Claude Tag**.